**Q: I assumed the tool evaluation report in the Claude Cookbook just gives pass/fail per task. Is there anything to help me see why a task went wrong?**

There is much more than pass/fail. In the Python "Tool evaluation" notebook (September 10, 2025), each task entry lists the Prompt, the Ground Truth Response (the expected answer), the Actual Response, a Correct mark of ✅ or ❌, and the Duration. Tool Calls is a JSON object holding each tool's `count` and a list of per-call `durations`, in this shape:

```json
{
  "calculator": {
    "count": 2,
    "durations": [9.56e-05, 9.87e-05]
  }
}
```

Two written parts close the entry: the agent's Summary of the steps it took and its Feedback on the tools. If either is missing, the report prints `N/A`.